**Q: Every `web_fetch` call started returning errors in all our Claude Managed Agents sessions at once. Nobody touched the agents or environments, and the sessions keep running. What else could it be?**

Ask whether an organization admin turned the tool off. The organization's web search and web fetch settings are on the Console's **Capabilities** page, at `https://platform.claude.com/settings/capabilities`, and they also apply in Managed Agents sessions.

When an admin disables one of these tools there, calls to it return an error result to the agent and the session continues, which matches what you describe. Setting `"enabled": true` on the tool's `configs` entry does not change that outcome. The same holds for `web_search` if that is the tool switched off.